Questions about whose plugin this is and who may use it are answered by five fields on a plugin object from the Claude Enterprise Plugins API, shown in this excerpt:

```json
{
  "owner": { "type": "organization" },
  "marketplace_id": "marketplace_01Lp8uM5qS1yG6tV3aW4kQ7r",
  "created_by": { "type": "api_actor", "api_key_id": "apikey_01Nq9vN6rT2zH7uW4bX5mR8s" },
  "organization_installation_preference": "available",
  "organization_installation_preference_inherited": true
}
```

What the plugin holds is reported elsewhere on the object. Its skills, MCP servers and other parts are listed in `components`, each with `type`, `name` and a nullable `description`. The scan result's `status`, `assessment` and `reason` are in `content_scan`, and `reach` completes the group.